**When Claude Code refuses options for a plugin**

If Claude Code declines to accept options for a plugin, one possible cause is that the user's organization blocks that plugin. This refusal began with version 2.1.337 on December 4, 2026. Switching to a different command among the following does not get around it, because the release applied the rule to all three: `/plugin install`, `claude plugin install --config` and `claude plugin configure`.